Raj has just finished a tool server for his team's build system. His manager hasn't yet issued him credentials for Claude, but he'd like to know today whether the server starts and exposes what he expects.

He can run the Python client from the MCP (Model Context Protocol) client tutorial, 2026-07-28 version, without a key. Its `main()` connects to the server first and checks the `ANTHROPIC_API_KEY` environment variable only afterwards. With no key, the client still connects and lists the server's tools, which confirms the connection. It then prints a hint and returns without starting the chat loop, so querying the tools with Claude has to wait for a key from the Claude Console.

```python
await client.connect_to_server(sys.argv[1:])

api_key = os.getenv("ANTHROPIC_API_KEY")
if not api_key:
    print("\nNo ANTHROPIC_API_KEY found. To query these tools with Claude, set your API key:")
    print("  export ANTHROPIC_API_KEY=your-api-key-here")
    return

await client.chat_loop()
```